**I'm new to the Anthropic Terraform provider and want to loop over the roles it gives me. What fields does each role actually have?**

Each entry in the `items` list of the `anthropic_rbac_roles` data source describes one RBAC Role through five attributes, all read-only:

- `id` (String): the ID of the role.
- `display_name` (String): the name of the role.
- `source` (Attributes): whether the role is built-in or custom.
- `created_at` (String): when the role was created.
- `updated_at` (String): when the role was last updated.

A loop that maps each ID to its name looks like this:

```hcl
data "anthropic_rbac_roles" "all" {}

output "role_names" {
  value = { for r in data.anthropic_rbac_roles.all.items : r.id => r.display_name }
}
```